**When to use orchestrator-workers**

The orchestrator-workers pattern, in which a central LLM plans subtasks and worker LLMs complete them, is meant for complex tasks whose subtasks cannot be predicted in advance. The Claude Cookbook names three situations where it fits. The task requires multiple distinct approaches or perspectives, the optimal subtasks depend on the specific input, or different strategies or styles have to be compared.